**Catching an overconfident bug finder at low cost**

A find agent tuned for recall usually reports duplicates, such as one root cause reached from two paths, and now and then a finding that doesn't hold up. An inexpensive remedy is to have a second, independent call confirm each finding and work out its severity anew rather than trusting the first agent's scoring. The vulnerability detection agent from the Claude Cookbook, dated April 22, 2026 and written with the Claude Agent SDK in Python, applies this by keeping finding and checking in different `query()` calls. The checking call is its triage step.